Filling in a certificate request for a dental-supply wholesaler's ordering assistant, a developer pauses at the name field. Should it hold the internal machine name of her MCP server, or something else? She has two routes, `catalog` and `invoices`.

With MCP tunnels on Claude Platform (research preview), the server certificate that the tunnel proxy presents must have a Subject Alternative Name (SAN) containing a DNS name that matches `<route>.<tunnel-domain>`. The name derives from the route and the tunnel's base domain, so the internal machine name does not meet the rule. With `tunnel.example.com` as a placeholder domain, she has two options:

```
catalog.tunnel.example.com
invoices.tunnel.example.com
```

or one wildcard of the form `*.<tunnel-domain>`, which covers all routes:

```
*.tunnel.example.com
```

The choice arises only when issuing through one's own PKI. The setup component's generated certificate already has a wildcard SAN.